The optional `scale` field on a hillclimb/v2 `Metric`, the object in `state.json` that defines what eval examples are graded on, gives the upper bound of the raw score range. Its default depends on the metric's `kind`: 1 for binary, and 10 for both float and judge. Any other range, such as 5 or 100, has to be set explicitly.

```json
{ "id": "quality", "kind": "float", "scale": 100 }
```